After moving her engineers to a self-hosted sign-in service, an administrator notices that the rules she configured in the claude.ai admin console no longer reach their Claude Code sessions. Her first idea is to copy every setting from the console into the new service's configuration.

The symptom is expected with Claude apps gateway, the self-hosted service between Claude Code and the model provider. Sessions signed in through the gateway don't fetch server-managed settings, meaning the ones set in the claude.ai admin console. Administrators deliver them from the gateway's `managed` block instead.

Copying is the right direction, with two exceptions. She must leave `forceLoginMethod` and `forceLoginOrgUUID` out of the `managed` block. If either is included, some signed-in sessions exit at startup. She moves the policy over, removes those two keys, and lets the gateway hand the settings to Claude Code.